**Same goal, three recipes: a slower second attempt after a refusal**

A team wants fast mode for the first try on the Claude API and standard speed for whichever model answers after a refusal. The right change depends on who performs the retry. If application code resends the request, it removes `speed` before sending. If the SDK's middleware retries (client-side fallback), each fallback entry gets a `null` speed, and `"standard"` is the wrong value there. If the API retries (server-side fallback), the entry takes `"standard"`; `null` also works, provided the `server-side-fallback-2026-07-01` beta is in use.